**Preventing invented skill names in Agent Skills**

An agent that loads Agent Skills through a dedicated tool, one that takes a skill name and returns the skill's content, should guard against requests for nonexistent skills. The safeguard is to limit the accepted values to real skill names: with `pdf-processing` and `data-analysis` installed, only those two are allowed. An enum in the tool schema is one way to express that limit, applied to the tool's `name` parameter. If the agent has no skills available, it skips registering the activation tool entirely.